An analyst who receives a discounted cash flow model from Claude and disagrees with an assumption can ask for it to be changed, and one who wants more depth can request further analysis. Adjusting a first pass is normal, since the Skill supplies the draft while judgment stays with the person. This follow-up step, asking for changes or extra work after the output arrives, is a listed best practice for Claude for Financial Services Skills. The six Skills are in research preview, and only Claude for Financial Services users who joined the waitlist and were approved can use them.